Streaming, in the Claude Platform Messages API, sends Claude's reply to an app a few words at a time. The app can display those words as they arrive, so its users begin reading while Claude is still writing the rest. The non-streaming call, `client.messages.create()` in the Anthropic Python SDK, behaves differently: it returns only after Claude has written the entire reply. An app that uses it has nothing to show in the meantime except a spinner, and that wait can last several seconds. Exact timing differs from one request to the next.